**Two coworkers disagree: one says Access Transparency works with Claude on Google Cloud, the other says it doesn't. Who's right?**

Each is describing a different offering. Claude Models on Google Cloud (Google managed) is a partner-operated platform, as is Amazon Bedrock, and Access Transparency, Anthropic's record of human access by its personnel, covers neither. For those, refer to the platform's own transparency controls. Claude Models on Google Cloud (Anthropic managed) is different: an organization with Enterprise Frontier Safeguards or Enterprise Data Controls gets Access Transparency turned on automatically for a workspace there once it takes certain steps in that workspace. Find out whether your deployment is Google managed or Anthropic managed and the disagreement is settled.